Containers for an observatory's night-log agent start up with their job IDs but no credential, and the developer is tempted to paste in the master key for the whole environment.

In self-hosted Claude Managed Agents, `ant beta:worker poll --on-work` runs a spawn script once per claimed work item and leaves `ANTHROPIC_WORK_SECRET`, the per-session credential, unset. The script extracts it from the work-item JSON on stdin:

```bash
#!/bin/bash
ANTHROPIC_WORK_SECRET="$(jq -r '.secret // empty')"
export ANTHROPIC_WORK_SECRET
exec docker run --rm \
  -e ANTHROPIC_SESSION_ID -e ANTHROPIC_WORK_ID -e ANTHROPIC_ENVIRONMENT_ID \
  -e ANTHROPIC_BASE_URL -e ANTHROPIC_WORK_SECRET \
  my-sdk-worker-image
```

Never log the secret, and pass it only to the sandbox serving that session. Do not forward `ANTHROPIC_ENVIRONMENT_KEY`, which gives access to every session in the environment. The worker runs on the secret alone from `ant` CLI 1.32.0, Python SDK 1.5.0, TypeScript SDK 0.125.0 or Go SDK 1.72.0 onward.